A referral packet is the per-provider output of the fraud-detection skill in Anthropic's Claude for Healthcare plugin, written as `packet-<npi>.html` plus an `.xlsx` file. Each packet contains exposure dollars, a scheme narrative, the exact NCCI, PFS, LEIE or LCD reference row that triggered each finding, the implicated claim lines and the adjudicator's reasoning. It also includes a verbatim policy excerpt, drawn from MLN1783722, the NCCI Policy Manual, or the governing LCD (local coverage determination) or state-manual paragraph.